**Briefing: what is kept when Claude follows a JSON schema**

Two Claude features constrain generation with a schema. Structured outputs apply a JSON schema to Claude's response, and the schema can be sent as raw JSON in `output_config.format`. Strict tool use is switched on by setting `strict: true` on a tool. Both rely on one grammar pipeline, and for that reason a single set of zero data retention (ZDR) terms describes both.

The ZDR eligibility is labeled "qualified". The items involved are handled as follows:

| Item | Structured outputs | Strict tool use |
|---|---|---|
| Prompts | Not stored | Not stored |
| Claude's outputs | Not stored | Not stored |
| JSON schema | Cached up to 24 hours since last use | Cached up to 24 hours since last use |
| Covered Models | Restrictions apply | Restrictions apply |

Two details in the table are easy to misread. The 24-hour limit counts from the most recent use of the schema, not from the first time it was sent. The caching also concerns the schema only, so an email submitted for extraction and the JSON that Claude produces from it are outside the cache.

On availability, structured outputs with a raw schema have stable status, not beta, on seven platform entries:

- Claude API
- Claude Platform on AWS
- Amazon Bedrock
- Amazon Bedrock (bedrock-runtime)
- Claude Models on Google Cloud (Anthropic managed)
- Claude Models on Google Cloud (Google managed)
- Microsoft Foundry

Bedrock and Google Cloud each appear twice because both of their variants are supported.